In its full workflow, the clinical-trial-protocol-skill from the anthropics/life-sciences repository runs six steps, numbered 0 through 5, in order. Before each one it consults the saved metadata, and a step already marked complete is skipped with the message "✓ Step [X] already complete". The skill also reports how far the run has come with the line "Progress: [X/6] steps complete" and shows an estimated remaining time.